**`anthropic.BetaManagedAgentsUserCustomToolResultEventParams` (Go SDK, beta)**

This struct builds the result of a custom tool call in Claude Managed Agents. `CustomToolUseID` holds the ID of the `agent.custom_tool_use` event being answered. `Content` is a slice of union values, and text goes in the `OfText` variant as a `BetaManagedAgentsTextBlockParam`. Calls whose `evaluated_permission` is `deny` get no result at all, and an `ask` is confirmed before the tool runs.

```go
&anthropic.BetaManagedAgentsUserCustomToolResultEventParams{
    CustomToolUseID: "sevt_abc123",
    Content: []anthropic.BetaManagedAgentsUserCustomToolResultEventParamsContentUnion{{
        OfText: &anthropic.BetaManagedAgentsTextBlockParam{Text: "All 42 tests passed."},
    }},
}
```